Zoom CoBrowse agent desk error `30308` (pincode not found, shown as `Cobrowse code not found`) has several fixes in the Zoom plugin's cobrowse-sdk troubleshooting guide. Make sure the customer session is active and not expired before the agent joins. Use the latest PIN emitted by the SDK's `pincode_updated` event. Have the agent re-enter a fresh PIN taken from a newly started customer session.